**I expected an artifact field in Compliance API transcripts. Where did the generated document go?**

*Claude built a report in Cowork, yet the assistant reply only says it's finished.*

Look in the tool calls. Content that Claude generates for an artifact appears inside tool-call inputs in the transcript, and each `tool_use` input is truncated to 10,000 bytes by default (up to about 1 MiB on request). The assistant response carries text output only, so it may not contain the report itself. User prompts are returned as `text` blocks. This layout holds for both Compliance API session families: local sessions on users' machines and remote sessions in the cloud.